An engineer lets his agent save notes to disk and expects token counts to fall. Instead the dashboard shows the same session growing with every document the agent opens.

He enabled the Claude API's memory tool (`memory_20250818`), which persists files across sessions. Its benefit appears when a later session starts with an empty window and reads the saved notes. In the Claude Cookbook context engineering notebook (March 20, 2026), Session 1 had memory enabled and still jumped from 3,296 to 168,218 tokens after four file reads. It finished after 8 turns with peak and final context both at 171,935 tokens and 0 context events.

For growth inside one session, he needs the features that operate on the current context. Compaction distills the window into a high-fidelity summary. Tool-result clearing drops old, re-fetchable results while keeping the record that each call happened. Both have first-party API support.